Altimate Code is a plugin in the Claude marketplace, listed at claude.com/marketplace/plugins/altimate-code. Its job is delegation: it passes dbt and data warehouse work to altimate-code, which the listing describes as a specialized CLI (command-line interface) agent. The two names are close but refer to different things. Altimate Code is the plugin, and altimate-code is the agent that receives the delegated work.